# Incident review (training example): wrong permissions after a clean upgrade

**Background.** In this practice case, a team upgraded self-hosted Claude Managed Agents from 0.16.0 to 0.20.0. The server started, and only one alert fired.

**The visible failure.** A scheduler kept sending `user.define_outcome` events and got `400` errors, because outcomes became unavailable after 0.16.0. The team moved the task text into a `user.message`. Outcomes that were open during the upgrade received no verdict; they should have been allowed to finish beforehand.

**Failures with no error**

- The same scheduler sent a number for each memory store's `access`. The numbers swapped meanings after 0.16.0, so every store got the other permission. The fix was to send `read_only` or `read_write`.
- A dashboard marked turns as done when their event streams closed. Streams now close after 10 minutes without an event, even though the turn might still be running.
- An agent on Claude Opus 4.8 with fast mode ran at standard speed because it didn't meet the fast mode requirements. Any model on Amazon Bedrock, Microsoft Foundry, or a `bedrock-invoke` model gateway is subject to the same check.

**Security findings.** These two come from the changes after 0.17.0, which a 0.16.0 deployment also has to apply.

- An internal service that verifies agent tokens had a deny rule on the `sub` claim. Nobody updated its rules for the new claims, so the rule let tokens through.
- Sign-in relied on GitHub Actions, an issuer shared with other organizations, as Google is. Without limits on who gets a role, strangers might be able to sign in, or the server might not start.

**Actions.** The team updated the verifier's rules, restricted role assignment, and changed the dashboard to reconnect and list past events.